A platform engineer learns that his messaging vendor has released a new version of its interface. He needs to know what differs from the old one, and he needs to move over without breaking the parts of his system that still expect the old format.

Claude Code, an agentic terminal tool that integrates into the development environment, can help with both. According to Anthropic's article "How to integrate APIs seamlessly" (October 27, 2025), Claude Code can analyze schema differences between API versions, meaning changes in the structure of the data, and generate migration code that maintains backward compatibility during transition periods.

He launches it in his project:

```
claude
```

He then asks it to compare the schemas of the two API versions and to write migration code that keeps things backward compatible while the transition is under way.